To hold down costs, the developer of an onboarding bot for warehouse staff trims the employee handbook by hand before each Claude API call. The trimmed version keeps dropping details, and sending the whole handbook means that it gets reprocessed every time.

Prompt caching replaces the trimming. It reuses previously processed portions of a prompt across API calls, which suits a large system prompt, document or conversation history, and it lowers latency along with cost.

Billing has two operations, each a multiple of the model's base input price. A cache write is charged when the handbook is first stored: 1.25x for a 5-minute cache or 2x for a 1-hour cache. A cache read, also called a hit, is charged when a later request retrieves it, at 0.025x to 0.1x. The read multiplier depends on the model, so no single figure covers them all.